The prompt improver in the Anthropic Console, announced by Anthropic on October 14, 2024, accepts feedback after it generates a new prompt. Users can tell Claude what is and isn't working, test the result, and repeat until they are satisfied. It can also modify both the prompt and its examples in response to arbitrary requests; Anthropic's example is asking for JSON-formatted outputs instead of XML-formatted outputs.